**`ttlMs` and `cacheScope` in MCP results**

`ttlMs` and `cacheScope` are caching hints in the Model Context Protocol (MCP), version 2026-07-28. Each list result, such as `tools/list`, carries them, and so does each `server/discover` and `resources/read` result. Clients should follow the hints as the specification's caching utility defines them. In particular, once a `list_changed` notification arrives, the client should treat a cached list as stale even if its TTL (time to live) has not expired.